The `any` and `tool` types of the Messages API parameter `tool_choice` force a tool call, and Claude Opus 5.6 answers both with a 400 error. The token counting endpoint rejects them in the same way. SDK spellings differ: `toolChoice` in Java and PHP, `ToolChoice` in C# and Go. Switch the type to `auto`, pair it with strict tool use or structured outputs, and state in the prompt when the tool applies.

```json
{ "tool_choice": { "type": "auto" } }
```

Under `auto`, Claude Opus 5.6 might skip the tool.